**How can I tell whether a limit was set on the workspace or just comes down from the organization?**

Read `source.type` on that limit in the Claude API's List Workspace Rate Limits response. A value of `workspace` means a workspace-level override is stored:

```json
"source": {
  "type": "workspace"
}
```

A value of `organization` means no workspace-level override is stored, so the organization's value applies. Those `organization` values are listed only when the request sets `include_inherited` to `true`. Since that query parameter defaults to `false`, a plain request returns overrides alone, and you need to add `include_inherited=true` before both kinds of source can show up in one response.